Running only a subset of tests is an option worth considering when evaluating the text-to-SQL prompts in Anthropic's claude-cookbooks repository, because the complete set of tests may need rate limits that are higher than normal. This caution appears in the README at `capabilities/text_to_sql/evaluation/README.md`, which documents the Promptfoo evaluation suite for the Text-to-SQL with Claude cookbook.